A site operator looking at visits made by Claude during a Claude Cowork session sees them as coming from the user's own device. Directing the session from a phone or from the web doesn't change this, because Cowork's browser traffic originates on the machine where the Claude Desktop app is running.